Before a demo, a solo developer of a tabletop-campaign generator searches for a form to apply for quicker output from Claude Mythos 5.2. She finds none and wonders whether she has missed a step.

What she wants is fast mode, which delivers up to 2.5x higher output tokens per second at premium pricing. For Claude Fable 5.2, Claude Mythos 5.2 and Claude Opus 5.5, there is no need to request access. These three models come with a default fast mode rate limit, which applies in the Start, Build and Scale usage tiers.

Her organization's usage tier is the thing to check. In Start, Build or Scale, she can set `speed: "fast"` on a Messages API request. An organization in the Evaluation tier can use fast mode with these models only once it moves to the Start, Build or Scale tier.